Zoom Client Authorization is one of four authorization use cases described in the `zoom-oauth` skill of the Zoom plugin for Claude. It uses a General app and the grant type `client_credentials`. The industry name given for it is the Client Credentials Grant, with the qualifier that it is chatbot-scoped. The skill recommends Client Authorization for apps that are a chatbot only, in Team Chat.